Exporting each Claude Tag Bundle's name, description, and instructions doesn't capture what the Bundle gives access to. The object that holds those three values leaves the granted access out. In the Claude Tag API, a beta limited to Claude Enterprise organizations, it's called the Bundle object, has the type `beta_claude_tag_bundle`, and is found on `beta/organization/claude_tag/bundles`.